# Decision Guide: What to Ask the Nansen Plugin for Claude

The Nansen plugin gives Claude crypto and blockchain analytics. Which capability fits depends on what the user already has in hand. The four cases below follow the plugin's Claude marketplace listing.

**You have only a name.** Start by resolving it. The plugin can find a token, an entity, an address label or a .eth/.sol domain, and this step is meant to come before deeper research.

**You have no particular token in mind.** Use screening. Tokens can be discovered through five kinds of filters: market, flow, sector, age and trader. Hyperliquid perps (perpetual futures) are screened by a different set of measures, namely open interest, funding and netflow.

**You have a token and want to know who is moving it.** Follow the flows. The plugin shows recent buyers and sellers of the token. It also shows how several groups that Nansen tracks are moving it: Smart Money, whales, exchanges and fresh wallets.

**You have a wallet.** Ask for a wallet analysis, and choose the part that matches the question:

- For holdings, request the full portfolio, which covers DeFi (decentralized finance) and perp positions.
- For performance, request PnL (profit and loss), both realized and unrealized.
- For dealings with others, request the top counterparties.
- For connections, request related addresses, such as first funders and deployers.

These cases can follow one another. A sector screen may surface a token, a flow question may show who bought it recently, and a wallet question may then examine one of those buyers.